Auto-compaction is the way Claude for Excel handles long sessions. Longer conversations are automatically compacted into new conversations, and the purpose is to avoid running out of context. The add-in does this for the user without being asked. Claude for Excel is the add-in that brings Claude into Excel, and it is generally available to Pro, Max, Team, and Enterprise plans.